Summer interns at a fashion retailer on Claude Enterprise should get a smaller Claude allowance than the design team they sit with, and some will be hired permanently in the autumn. The HR systems developer wants to automate both moments without touching the team's settings.

A per-user override in the Spend Limits API handles this. `POST /v1/organizations/spend_limits` pins a member to a specific spend limit regardless of what they would otherwise inherit from a group, seat tier or organization default.

On conversion, `DELETE /v1/organizations/spend_limits/{spend_limit_id}` removes the override and returns the member to the inherited limit. One case deserves a check: if no inherited limit exists, the deletion leaves that person unlimited. Reading `GET /v1/organizations/spend_limits/effective` afterwards shows the outcome.

The `POST` and `DELETE` calls need an Enterprise Admin API key with `write:spend_limits`; the read needs `read:spend_limits`.